A board member at a specialty insurer hears a colleague dismiss AI in underwriting as something that never leaves the trial stage. She recalls that AIG had a project of this kind and asks her assistant to find out how widely it had actually spread.

The count appears in Anthropic's case study "Reinventing commercial underwriting": eight AIG business lines were using Claude as of March 31, 2026. AIG had expanded Underwriting by AIG Assist, the tool it built in collaboration with Anthropic to process and analyze submission data, to eight lines of business over the preceding year. The rollout was not described as finished, as AIG was continuing to scale the tool across the company. The assistant's briefing should therefore give the number eight together with its date, and note that expansion was still under way at that point.